When Anthropic's claude-cookbooks research agent runs with no authenticating gateway in front of it, as on Tier 2 where Modal hands out a public tunnel, the server can demand a bearer token. All `/sessions/*` paths then need `Authorization: Bearer <token>`, and `/health` remains reachable without it. The protection is minimal and does not replace a gateway, since session identifiers (session_ids) are not scoped to callers. The environment variable that turns this on is `AGENT_AUTH_TOKEN`.